Eight thousand flashcard sets have to exist before a language-learning app launches its Portuguese course. The app's study assistant already runs on Managed Agents, and the developer hopes to queue all 8,000 jobs through it, wait a day, and pay half price.

That route is closed, because batch processing is not available for Managed Agents. The Message Batches API on Claude Platform, which handles many requests asynchronously at a 50 percent discount, works on Messages API requests, and there it is available with all models.

The developer can therefore write each flashcard set as its own Messages request, give it a unique `custom_id`, and submit the requests together as a message batch. One batch holds up to 100,000 requests or 256 MB, whichever limit is reached first. Most batches finish in under an hour, although processing can take up to 24 hours.